**Scheduled tasks after automatic import in Claude Desktop**

Automatic import is the Claude Desktop feature that copies a user's earlier work on the same device so that it appears under an Enterprise Admin Console organization. When it migrates scheduled tasks, every task arrives set to **Default model**. A task that was on stays on, and a task that was off stays off. One exception applies: if the user had already made a scheduled task in the organization, their earlier tasks in the same tab, either Claude or Code, can arrive turned off instead.